**Is it fine to model Plugins API error codes as a fixed enum that rejects anything else at parse time?**

Don't reject unknown values. The Claude Enterprise Plugins API might add new `error_code` values, so a closed enum could break on a valid response. Treat a code you don't recognize the way you treat its HTTP status.

```python
def handler_for(status, body, by_code, by_status):
    details = body["error"].get("details") or {}
    code = details.get("error_code")
    return by_code.get(code, by_status[status])
```

This Python sketch uses your specific handler when it knows the code and falls back to the status handler otherwise. An unfamiliar code on a 409, for example, gets your ordinary 409 handling. The fallback also covers errors that carry no `error_code`.